**Two repos, two SDK versions, one tool definition**

*We paste the same `betaZodTool` tool into two TypeScript projects. One is on a current `@anthropic-ai/sdk`, the other lags behind. Where's the cutoff for passing `eager_input_streaming` directly?*

The cutoff is 0.136.0. From that release on, the beta `betaZodTool` helper takes the flag as an option. Earlier releases need it spread onto the returned tool:

```typescript
const options = {
  name: "get_weather",
  description: "Get current weather for a location",
  inputSchema: z.object({ location: z.string() }),
  run: async ({ location }: { location: string }) =>
    `72°F and sunny in ${location}`,
};

// 0.136.0 and later
const current = betaZodTool({ ...options, eager_input_streaming: true });

// before 0.136.0
const earlier = { ...betaZodTool(options), eager_input_streaming: true };
```

Check the installed version in each project and use the matching form. In both cases the purpose is the same: stopping the Claude API from buffering each tool-input parameter, which would deliver `input_json_delta` in a single burst at the end.